**0.983 versus 0.398: picking the chunk**

Scores of 0.983 and 0.398 decide which of two text chunks a vector database hands back. The higher score belongs to a chunk on software engineering and the lower to a chunk on medical research, each measured against a user's question about what the software engineering department did this year. The software chunk wins because a cosine similarity nearer to 1 indicates a closer match. This comparison is the worked retrieval example in Claude Academy's walkthrough of RAG (retrieval-augmented generation).